# Ticket reply: why the admin script cannot update the shared issuer

**Ticket.** "Our script authenticates through Workload Identity Federation with an `org:admin` access token. It edits most federation rules without trouble, but it cannot update our identity provider's issuer record or edit two of the rules. Is the token broken?"

**Reply.** The token is working as designed on Claude Platform. An `org:admin` access token can create or modify federation rules of two scopes only, `workspace:developer` and `workspace:inference`. It also cannot update an issuer once that issuer backs a rule with some other scope. Your issuer backs four rules, and two of them fall outside the permitted pair.

*The tunnel rule.* A teammate created it from the create-tunnel modal window in the Claude Console, which locks the scope to `workspace:manage_tunnels`. Tokens under that scope call the MCP tunnels API. They can create, list, get, and archive tunnels, register and archive CA certificates, and reveal or rotate the tunnel token. Your script cannot modify this rule.

*The flagged-message rule.* Its scope is `flagged_messages:read`, which grants the Safety Cases API endpoint that reads a flagged message from any workspace in the organization. Three requirements apply to it:

- An organization admin has to create the rule in the Claude Console.
- Editing the rule, or changing its issuer's signing keys, is reserved for an organization admin.
- The rule's service account must hold the `admin` organization role.

**Next step.** Remove those two rules and the shared issuer from the script's list of managed objects. Send the signing-key change to an organization admin, because the issuer backs the `flagged_messages:read` rule.